**Q: When I set up Zoom event subscriptions, are they tied to one meeting or to everything?**

Mostly to everything in the account. The partner-built Zoom plugin for Claude, in its guide "Retrieve Meeting Details and Subscribe to Events", stresses that most Zoom event subscriptions are account-level rather than meeting-specific. Webhooks and WebSockets are both account-level, so your handler, the code that receives the events, has to filter them by meeting ID. The Reports API is account-level too, and there you narrow the results by querying with a meeting ID. The Meeting SDK and RTMS are the meeting-specific options in the guide.